**Q: I tried testing a local build with `--plugin-dir` and got told it's "locked". Our admin has that plugin set to `false`, so why does it block my copy?**

The value doesn't matter for the lock. Once a plugin's id appears in Claude Code's managed settings `enabledPlugins`, as `true` or as `false`, it takes the highest precedence in a terminal session. A `--plugin-dir` copy whose manifest name matches the name part of that id isn't loaded, and Claude Code shows:

```
--plugin-dir copy of "<name>" ignored: plugin is locked by managed settings
```

For a managed id written as `name@marketplace`, the match is against the `name` portion.